**Newbie question: I closed my terminal, opened another, and want to run compose commands on the MCP tunnel. Anything to do first?**

Export the tunnel token again. The Docker Compose file for MCP tunnels on Claude Platform (research preview) picks up `TUNNEL_TOKEN` from the host environment and has no fallback value, so the export must be repeated in each fresh shell and after every host reboot.

If you installed with programmatic access, the token is in a file under `mcp-tunnel/`:

```bash
export TUNNEL_TOKEN=$(sudo cat data/tunnel-token)
```

If you installed manually, use the value you copied from the Claude Console:

```bash
export TUNNEL_TOKEN='eyJ...'
```

With the variable set, commands such as `docker compose up -d` can pass the token to cloudflared.